**Q: Since our org turned on `requireCoworkFullVmSandbox`, an MCP server from one of our Cowork plugins can't reach its host. I thought network settings never touched MCP servers?**

A: Plugins can be an exception. Model Context Protocol (MCP) servers that a Cowork plugin adds, including its connectors, are usually outside the virtual machine (VM) where shell commands run. In some setups, such as with the `requireCoworkFullVmSandbox` managed setting on, Claude might start them in the VM or contact them from it. The network settings then apply to that traffic, and a host that isn't allowed is blocked. On Team and Enterprise plans, the admin lists domains under **Additional allowed domains**.

Claude Desktop ignores `requireCoworkFullVmSandbox` when an organization deploys it with its own model provider.